**Q: My understanding is that the buyer-list skill in Anthropic's Investment Banking plugin treats a head-to-head rival differently from a company in a neighboring market. Correct?**

A: Correct. The buyer-list skill in anthropics/financial-services sorts strategic acquirers into four categories: direct competitors, adjacent players, vertical integrators and platform builders. The two you describe are the first two. Direct competitors are companies in the same space as the target that would gain market share, and their rationale is revenue synergies, eliminating a competitor and scale. Adjacent players are companies in adjacent markets that could expand into the target's space, and their rationale is product extension, cross-sell and new market entry.